Phase 2 of the cowork-plugin-customizer workflow, in Anthropic's knowledge-work-plugins repository, is Create Todo List. The list of changes is scoped to the customization mode. For scoped customization it includes only items related to the section the user asked about. For general customization Claude reads the plugin files, understands the current config and identifies what needs to change based on the user's request. For generic plugin setup Claude finds all `~~` placeholders (template values to replace) and groups them by theme, using:

```
grep -rn '~~\w' /path/to/plugin --include='*.md' --include='*.json'
```